**A warm sandbox before the first question**

So that the sandbox is already warm when the first question arrives, a Managed Agents session is opened as soon as the page loads rather than on the first message. Each browser gets one session, remembered through a cookie named `roadtrip_planner_session_id`. You can see this by running `npm run dev` and visiting http://localhost:3000 in Anthropic's road trip planner quickstart, a Next.js chat built on Claude Managed Agents.